**Q: Our homework checker asks Claude Sonnet 5.6 arithmetic questions ending in "Number only", then appends rounding rules as a system-role message. Some answers are wrong. Related?**

It may well be. On Claude Sonnet 5.6, a mid-conversation `role: "system"` message placed immediately after a question that requests only a calculation's result can make the model skip thinking and get the answer wrong. For this case, move the text into the user message of your Claude API request and put it ahead of the question:

```json
"messages": [{"role": "user", "content": [
  {"type": "text", "text": "Round results to two decimal places."},
  {"type": "text", "text": "What is 47 / 13? Number only"}
]}]
```

Claude Sonnet 5.6 otherwise supports mid-conversation system messages on supporting platforms; the warning concerns this specific placement.